`code-explorer` agents, launched in Phase 2 (Codebase Exploration) of the `/feature-dev` workflow in Anthropic's Feature Development Plugin, return comprehensive analyses that include key files to read. The workflow then has Claude read every identified file to build deep understanding and present a comprehensive summary of findings. An example in the plugin's README lists such files like this:

```
Key files to understand:
- src/auth/AuthService.ts:45 - Core authentication logic
- src/middleware/authMiddleware.ts:12 - Request authentication
- src/config/security.ts:8 - Security configuration
```